For a developer choosing between a $1.13 USD and a $1.68 USD research task, the difference in Anthropic's measurement was 57.2% against 59.6%. The gap of 2.4 points had a 95% interval from 1.0 to 3.8, which excludes zero, and came at about 1.5 times the price. The cheaper setting was Claude Sonnet 5.5 at `high` effort, and the pricier one was Claude Opus 5.5 at `medium`. Both figures come from November 3, 2026, and cover only the 44 DeepResearch Bench II tasks that all settings answered and the judge graded in full.